**Paying for Claude consumption with no specific limits**

Some organizations using Claude do not work against a specific usage limit at all. What they pay depends on how much they consume, and members can follow that consumption by opening Settings > Usage at claude.ai/settings/usage. This arrangement does not cover every Enterprise customer, because seat-based Enterprise plans do have session and weekly limits. It describes organizations on a usage-based Enterprise plan.